A person on the Free plan can give Claude task-specific packages of instructions, scripts, and resources, and so can someone on Pro, Max, Ultra, Team, or Enterprise. All six plans share a prerequisite: these packages execute inside Claude's code sandbox, so the setting that permits code execution has to be active. The packages are skills, used in claude.ai and the Claude desktop app, and the required setting is Code execution and file creation.